Tool result clearing, strategy name `clear_tool_uses_20250919`, is the context editing strategy best matched to agentic workflows that make heavy use of tools. The reasoning is simple: once Claude has processed an older tool result, for example the contents of a file or a set of search results, that result is no longer needed. Context editing is a beta Claude API feature. With the Python SDK, these two arguments to `client.beta.messages.create` enable the strategy with default options:

```python
betas=["context-management-2025-06-27"],
context_management={"edits": [{"type": "clear_tool_uses_20250919"}]},
```